`td-build-planning` is the planning skill in the TouchDesigner plugin for Claude, a marketplace plugin for building and refining TouchDesigner projects. Its description names four activities: scouting networks, deciding operators, allocating positions and phasing the work. The description also says when it applies: "Use before any multi-operator build." The skill therefore belongs ahead of construction whenever a build involves several operators.